A new hire on a security team understands attacks well but has never learned the query syntax of the log tools. Her first task is to find out who is using consumer VPN services in suspicious ways.

On the Artemis security platform, built on Claude, she could ask in English. Anthropic's case study on Artemis uses nearly this example: an analyst asks to see suspicious commercial VPN usage across the organization, then follows up to review a detailed report, with context maintained across the interaction. Analysts can also hunt threats, build new detections through conversation and investigate specific alerts in the same way. None of it requires knowing SPL, SQL, KQL or any other domain-specific language.